`stream.Current()` yields the live event under inspection when Go code tails a Claude Managed Agents session after reconnecting. If the event's `ID` is already in the seen set built from the history, the loop moves on with `continue`. Otherwise the ID is added and the event goes to a type switch on `event.AsAny()`, where a `BetaManagedAgentsAgentMessageEvent` can have its text blocks printed. After the loop, `stream.Err()` is checked.

```go
for stream.Next() {
    event := stream.Current()
    if _, seen := seenEventIDs[event.ID]; seen {
        continue
    }
    seenEventIDs[event.ID] = struct{}{}
    switch event := event.AsAny().(type) {
    case anthropic.BetaManagedAgentsAgentMessageEvent:
        for _, block := range event.Content {
            fmt.Print(block.Text)
        }
    }
}
if err := stream.Err(); err != nil {
    panic(err)
}
```